Claude Haiku 5.5 lists the same month, June 2026, for two different specifications: its training data cutoff and its reliable knowledge cutoff. The second term means the date through which the model's knowledge is most extensive and reliable. Claude Fable 5.2 also has a reliable knowledge cutoff of June 2026. Claude Sonnet 5.6 and Claude Opus 5.6 extend further, to October 2026.